**Fast mode and Resumable Messages on Google-managed Claude: yes or no?**

Yes to both, each with a condition. On Claude Models on Google Cloud (Google managed), Resumable Messages is in beta, and fast mode works on supported models only, so confirm that your model is one of them.

The offering also supports the Messages API, prompt caching, thinking, citations, structured outputs and tool use. Don't read that as the complete inventory. For a feature not named here, find it in the Features overview, which lists every feature, and open the feature's own documentation page. That page shows whether Claude Models on Google Cloud (Google managed) supports it.